**TLS-terminating proxy setup for Claude Code and the Agent SDK**

A TLS-terminating proxy, which decrypts and re-encrypts HTTPS traffic so that it can inspect or modify it, has three requirements in a Claude Code or Agent SDK deployment:

1. Run the proxy outside the agent's container.
2. Install the proxy's CA certificate in the agent's trust store, so the agent trusts the certificates the proxy presents.
3. Set `HTTP_PROXY` and `HTTPS_PROXY` so that traffic is routed through the proxy.

```bash
export HTTP_PROXY="http://localhost:8080"
export HTTPS_PROXY="http://localhost:8080"
```

Not every program respects these variables, and some may connect directly.